`convert_tools` is the function that the Rust Model Context Protocol (MCP) tutorial client (2026-07-28) applies to the tool list it received from the server. It turns the rmcp tools into the form used in model requests. The call comes at the end of `connect_to_server`, where the result is saved in the `tools` field of `MCPClient` and the active session is saved in the `session` field.

```rust
self.tools = convert_tools(&rmcp_tools);
self.session = Some(session);
Ok(())
```